Two test agents at a second-hand bookshop misbehave in the same locked-down sandbox. The one that files restock tasks in Linear never starts. The one that looks up edition details starts normally and finds nothing.

Both symptoms trace to `limited` networking in the Claude Managed Agents environment, where a missing allowance surfaces differently depending on what is blocked.

- **MCP servers fail at the start.** If the agent declares MCP servers and the environment has neither `allow_mcp_servers: true` nor every server domain in `allowed_hosts`, session creation fails with a 400 that names the blocked hosts.
- **Web tools come back empty.** With `web_search` or `web_fetch` enabled and no hosts listed in `allowed_hosts`, those tools return no page or search result.

The restock agent needs the MCP allowance, and the 400 message shows which hosts to add. The lookup agent needs its bibliographic sites listed in `allowed_hosts`.